**Getting Claude to spot legal risks in a contract**

Serious legal problems in a contract can go unnoticed when Claude analyzes it with no perspective assigned. Supplying a role such as General Counsel improves its identification of crucial issues, which could save a company from significant risks. The technique is role prompting, with the role context provided through XML tags. It was described this way in a Claude 3 era test answer in the Claude Cookbook's RAG (retrieval augmented generation) guide of July 2, 2024, whose recorded run used Claude 3 Haiku for generation.